Claude Platform on AWS and Claude Models on Google Cloud (Anthropic managed) share a procedure for moving from Legacy ZDR (Zero Data Retention) to Enterprise Frontier Safeguards (EFS), Anthropic's beta with customer-owned storage. An organization with Legacy ZDR on either platform creates a new workspace. While creating it, the organization selects **Enterprise Frontier Safeguards**.